The entry for Access Transparency in Anthropic's claude.com changelog is labeled by department and by account type. Under department it names Security and Legal, and under account type it names API. Access Transparency itself is the feature that records an event when Anthropic personnel read an organization's retained Claude Messages API and Claude Code content.